**Commit and push review in the security-guidance plugin**

The commit and push review is the deepest layer of Claude Code's security-guidance plugin. It starts in the background when Claude runs `git commit` or `git push` through its Bash tool, and is capped at 20 reviews per rolling hour. Commits from your own shell, including the `!` shell escape inside a session, are not reviewed. The agentic form needs Python 3.10 or later and the Claude Agent SDK, which the plugin installs on first run. Without them, first-party authentication falls back to a single-shot review, and third-party providers such as Amazon Bedrock skip the review.